How does a language model learn which of several possible outputs people would rather read? One method gathers two or more sample texts and has humans rank them. Reinforcement learning then encourages the model to favor outputs similar to the samples that earned higher ranks. This combination of human rankings and reinforcement learning was used in training Claude, and its name is RLHF, or reinforcement learning from human feedback.